A proxy for Claude Desktop on 3P (third-party) is given either as the URL of a proxy server or as a proxy auto-config (PAC) URL. The PAC address goes in `egressProxyPacUrl`, and the server address goes in `egressProxyUrl`. Administrators should note that these two Connection keys are listed without an Admin Console badge. By default, unless a label in a key's entry says otherwise, a key is set through an MDM profile, the local configuration file or a bootstrap server.